A research assistant maintains an MCP server for a geology lab. One tool can return both a brief summary file that every request depends on and a huge raw dataset that most requests never use. She has to decide whether each should be sent in full or merely referenced.

The tool-design reference in the `build-mcp-server` skill, part of the `mcp-server-dev` plugin in anthropics/claude-plugins-official, sets out the choice. A `resource_link` is a pointer that the client fetches later; the reference recommends it for large payloads or when the client might not need the content, so the client can decide. An embedded `resource` inlines the full content; the reference recommends it when the content is small and always needed. By that rule, her raw dataset goes out as `{ type: "resource_link", uri, name?, description? }` and her summary as `{ type: "resource", resource: { uri, text|blob, mimeType } }`.